The Compliance API route `GET /v1/compliance/transparency_log/inclusion?leaf_index={index}` addresses entries of the Access Transparency log (beta) by position alone. It returns an inclusion proof, the evidence that one event is part of your organization's append-only, signed log. The route offers no lookup by activity ID. That restriction costs a client nothing, since the needed position is delivered on the event itself: the Activity Feed serves it as `transparency_log_leaf_index`, and that number goes into the `leaf_index` parameter.